**Where former Dispatch users find next steps**

Two questions follow the retirement of Dispatch, the limited beta feature of Claude Cowork that had Claude work on a computer in response to phone messages. One is how to keep Dispatch memory and chats, which move only by the user's choice. The other is where to continue working. Both are answered at https://support.claude.com/en/articles/13947068, the Claude support article called "What happened to Dispatch in Claude Cowork".